Model deprecations, a reference page of Claude Platform, tells developers the lifecycle status of a Claude model and the retirement commitment attached to it. Its address is https://platform.claude.com/docs/en/about-claude/model-deprecations, and its scope is every Claude model. Claude Opus 5 illustrates the two kinds of information involved: its status is "Active (legacy)", and its retirement is set for not sooner than July 24, 2027. Someone running a different Claude model consults the same page for that model's status and commitment.